A host who needs to moderate a session and control its layout from a dashboard is the user in one of the macOS scenarios for the Zoom Video SDK. Command channels for operator commands at runtime may be added to the design, but they are optional. In the partner-built Zoom plugin for Claude, published in anthropics/knowledge-work-plugins, this design is called the broadcast control workstation.